**Q: What JSON body does the pause endpoint expect on a self-hosted Claude Managed Agents server? And is it harmless to try on a live agent?**

It takes no body. Put the agent's ID in the path, then add the version header, the beta header and one authentication header (the server API key below):

```bash
curl "$ANTHROPIC_BASE_URL/v1/agents/agent_local_011CYm1BLqPXpQRk5khsSXrs/pause" \
  -sS \
  --fail-with-body \
  -X POST \
  -H "x-api-key: $ANTHROPIC_API_KEY" \
  -H "anthropic-version: 2026-10-21" \
  -H "anthropic-beta: managed-agents-2026-04-01"
```

Don't treat it as a harmless test, because the call destroys state. The sandboxes of the agent's sessions end, including those of idle sessions. So do the sandboxes of coordinators' sessions in which this agent is running a command. When you unpause, those sandboxes' processes and logs stay gone, along with any files that were outside a `/workspace` volume.